Adversity Preparation is Phase 7 of the Skill 9 Meta-Framework in the scientific-problem-selection skill of Anthropic's Bio-Research plugin. It runs Skill 6 over about 2 days. The researcher anticipates likely failure modes, identifies an upgrade opportunity for each one, maps the project ensemble (a family of related projects), creates crisis response protocols, and writes an Adversity Playbook of 2-3 pages. The checkpoint asks: "Are you prepared to see adversity as opportunity? Have you planned how to upgrade, not just fix?"